**I'm an admin. Am I right that I can now stop our developers from exempting more commands from Claude Code's sandbox?**

Yes. Claude Code's sandbox limits which files and websites Claude's commands can reach, and there is a list of commands that run outside it. Since the week of December 7–11, 2026, admins can keep people from adding to that list, which lets the admin decide what runs outside the sandbox. Anthropic described the control in its December 12, 2026 changelog post, "Also shipped this week: December 7–11".